**Runner's job or report builder's job?**

In the `/claude-api hillclimb` loop, which repeatedly changes a Claude-powered app and re-runs a fixed eval, file ownership is split. The runner writes each round's result files into `vN/`. The report builder, full or lite, reads those files and regenerates output from them. A runner should contain no code for the score file under `trajectory/`, since the builder alone produces `trajectory/scores.tsv`.